**`skills` on `anthropic_beta_agent`**

`skills` is an optional list on the `anthropic_beta_agent` resource of the Anthropic Terraform provider, and it names the skills available to a Managed Agents agent. An entry can be an `anthropic` block or a `custom` block. Both kinds of block have the same two optional String attributes, `skill_id` and `version`.

```terraform
resource "anthropic_beta_agent" "example_beta_agent" {
  model  = { id = "claude-opus-5-5" }
  name   = "My First Agent"
  skills = [{ anthropic = { skill_id = "xlsx" } }]
}
```